The same test went green on Monday, red on Tuesday and green again on Wednesday, though Idris changed nothing. He is a support engineer whose reusable instructions have an agent sort incoming tickets into categories.

Evaluation of Agent Skills surfaces this inconsistency as a high `stddev` (standard deviation) in the benchmark, the summary statistics saved to `benchmark.json`. That figure is only meaningful when each eval is run multiple times. Two causes are possible when an eval passes on some runs and fails on others. The eval may be flaky, meaning sensitive to model randomness. Or the skill's instructions may be ambiguous enough that the model interprets them differently each time. The fix is to tighten the instructions: Idris should add examples or more specific guidance, for instance a sample ticket placed in its correct category, to reduce the ambiguity.